# Settlements, cards and payroll in a month-end close

A ledger records what a business has booked, and a month-end close tests those entries against outside records. The month-end-prep skill in Anthropic's small-business plugin (GitHub repository anthropics/knowledge-work-plugins) can draw on a wider set of systems for this test. Its file `reference/v2_sources.md` maps them: Shopify, NetSuite, Xero, MYOB, Zoho Books, Ramp, Expensify, Gusto and QuickBooks Payroll. Adding any of them changes neither the sequence of the close nor the close packet, the set of files delivered at the end. The skill puts it as "Same close sequence, same packet. More sources reconciled."

Three kinds of outside record each answer a different question.

**Did the sales arrive as money?** Shopify settlement reconciliation is a first-class leg of the close. The skill's reason is that orders, payouts and fees each land differently, which makes Shopify a common origin of unexplained gaps.

**Was spending coded?** Ramp and Expensify contribute card and expense detail. With it, the close can bridge the difference between what was spent and what was coded in the ledger.

**Does payroll expense match the pay runs?** Gusto or QuickBooks Payroll reports the payroll that was actually run, as month totals for gross pay, employer taxes, net pay and contractor payments. Step 5a of the skill sets the ledger's payroll expense against those figures, so the comparison is with what was paid rather than what was planned. Only totals are used, and the skill states that no per-person data enters the packet.